# Annotated request: one line that gives Claude live web access

A hiking app wants to tell users whether a trail has reopened, which may have changed after a model's knowledge cutoff. The web search tool, a stable Claude Platform feature, covers this need by letting Claude read real-time web content. Here is the Messages API call in the Python SDK:

```python
client = anthropic.Anthropic()

response = client.messages.create(
    model="claude-opus-5-6",
    max_tokens=4096,
    messages=[{"role": "user", "content": "Has the coastal trail reopened this week?"}],
    tools=[{"type": "web_search_20260318", "name": "web_search"}],
)
print(response)
```

**`"name": "web_search"`** identifies the tool. Any further settings, such as `max_uses`, domain lists or `user_location`, are added inside this same dictionary.

**`"type": "web_search_20260318"`** selects the version. Of the three versions, this is the most recent. It includes dynamic filtering, in which Claude writes and runs code to trim search results before they enter the context window, and it adds response inclusion control for agentic workflows. Dynamic filtering requires a Claude 4.6 or later model or Claude Mythos Preview. By default this version is not eligible for Legacy ZDR, EFS ZDR or HIPAA readiness.

**The entry that is absent.** No code execution tool appears in `tools`, and none is needed. From `web_search_20260209` onward, the tool's `allowed_callers` field defaults to `["code_execution_20260120"]`, and the API sets up the code execution for the request on its own. Only standard token costs apply to those code execution calls.

**`print(response)`** shows what came back. Search results are returned in the API response, and the answer cites the sources it drew from them.